A solo advisor has no risk analytics platform connected and hopes a rough stress estimate can be worked out from typical bond and stock sensitivities. The portfolio-rebalance-review skill in Anthropic's Claude for Financial Advisors plugin rules that out. When the portfolio analytics platform (for example BlackRock Advisor Center) isn't connected, Step 2b is skipped entirely and the review carries on unaffected. Claude is told never to mark a figure "pending" because the skipped step would have produced it. It is also told not to compute any volatility, stress, scenario or risk-driver figure itself, whether from assumed sensitivities, asset-class rules of thumb or the holdings, and not to put a substitute table in the step's place. One route stays open: a figure that another connected system returns itself can be quoted, attributed to that system and paired with its reference.